**Ways to get test cases into the Anthropic Console's Evaluate feature?**

There are three. You can add test cases manually, import them from a CSV file, or ask Claude to auto-generate them with the "Generate Test Case" feature. After they are in place, you can modify the cases as needed and then run all of them in one click. Anthropic introduced Evaluate, the Console's feature for testing prompts against many inputs, on July 9, 2024.